**Prompt engineering and prompt evaluation with Claude**

Prompt engineering and prompt evaluation are the two concepts a developer needs in order to build reliable AI applications on the Claude API. Prompt engineering supplies techniques for writing better prompts. Prompt evaluation measures how well those prompts actually work. The two cover different parts of the job: the first shapes the text sent to Claude, and the second checks its effectiveness. A well-written prompt is only the beginning of the work when the application has to be reliable.